**Q: I spotted an entry in our Claude Compliance API feed about a webhook secret being updated. Does the old secret keep working for a grace period afterwards?**

No. The `platform_webhook_endpoint_secret_updated` activity means that a webhook endpoint's signing secret was rotated and that the previous secret was invalidated immediately. There is no overlap window in which the old secret stays valid.

The activity points to the affected endpoint through `webhook_endpoint_id`, a tagged ID such as "wep_01HX...". You can list just these rotations from the activity feed by filtering on the type:

```
GET /v1/compliance/activities?activity_types[]=platform_webhook_endpoint_secret_updated
```

Each result includes an `actor`, along with optional fields such as `created_at` and `workspace_id`.